**`/rewind` and `/clear` after a policy block**

`/rewind` and `/clear` are the two ways forward when your organization's policy blocks a request in Claude Code: run `/rewind` and change the message, or run `/clear`. Claude Code 2.1.325 (November 13, 2026) added a line beneath the policy error that spells out these options.